**Style guide entry: naming tool classes for Claude in Java**

In the Anthropic Java SDK, a tool class has two names: the Java one, and the tool name that Claude's tool calls carry. The second is computed from the simple name of the class unless it is overridden. These rules keep the two in step.

**Rule 1. Know the conversion.** All letters end up lowercase. An uppercase letter gets an underscore in front of it in exactly two situations: when the previous character is a lowercase letter, or when it sits between an uppercase letter and a lowercase letter. Nothing else produces an underscore.

| Class | Tool name | Reason |
|---|---|---|
| `GetWeather` | `get_weather` | `W` follows lowercase `t` |
| `ParseJSON` | `parse_json` | only `J` follows a lowercase letter |
| `MyJSONParser` | `my_json_parser` | `P` has uppercase before it and lowercase after it |
| `S3Upload` | `s3upload` | `U` follows a digit |

**Rule 2. Review any name with a digit.** A capital letter after a digit starts no new word, so such names run together. If `s3upload` is not the desired result, set the name with `@JsonTypeName`. The SDK takes the annotation's value as written and does not convert it.

```java
@JsonTypeName("upload_to_s3")
static class S3Upload {
    public String key;
}
```

**Rule 3. Dispatch on the tool name, never the class name.** `toolUseBlock.name()` on a `BetaToolUseBlock` returns the name in Claude's call. Compare it first, then parse the input:

```java
if ("get_weather".equals(toolUseBlock.name())) {
    GetWeather tool = toolUseBlock.input(GetWeather.class);
}
```

For the annotated class above, the string to compare is `"upload_to_s3"`. A comparison with `"GetWeather"` or `"S3Upload"` would not match what Claude sends.